**The `event_handler` streaming API in the Anthropic Python SDK**

`event_handler` was the old streaming API of the Anthropic Python SDK. Version 0.28.0 removed it on 2024-05-30 as a breaking change. Version 0.27.0, dated the same day, had refactored both message streaming and tool streaming to an event iterator structure. Streaming helpers for beta messages were a later addition, arriving in version 0.43.0 on 2025-01-14.